`gateway_api_format: anthropic` is the default gateway format setting in the manifest of the Claude Office add-ins (Excel, PowerPoint, Word, Outlook). With this format, the add-in takes custom model names from the LLM gateway's model list, which the gateway serves at `GET /v1/models`. This differs from Claude Code, where custom model names are configurable through environment variables.

```
gateway_api_format: anthropic
```